**Research bills that grew between model versions**

Higher cost per task after moving a search or document agent from Claude Opus 5.5 to Claude Opus 5.6 may come from extra reading, which Claude Opus 5.6 can do on some such tasks. Savings of 10–33 percent on document and research tasks were measured by Anthropic with an instruction to search narrowly and keep tool output small. Web research and workflow scores dipped slightly, and coding is outside its recommended use. This is the pattern of keeping research focused.